**`server/discover` errors and file transfers**

`server/discover` is a request that an MCP server responds to, and some error responses to it stop Claude's file transfers. If your server responded with such an error in the last day, no file moves between Claude and your tool, and Claude shows no error. Wait a day, and then start a new session. File transfers run on the experimental extension `io.modelcontextprotocol/files`, so expect breaking changes.